A university's IT group runs Claude for admissions, library help and course planning, each in its own workspace. A notice says one bucket is failing. A hand-kept spreadsheet of which department uses which bucket is months out of date.

The Admin API holds the current mapping. The organization webhook event `external_storage.failed` (Claude API, beta) names only the customer-owned storage bucket, in `data.id` with the prefix `estrg_`, and says nothing about workspaces. To find the affected ones:

1. List the organization's workspaces with `include_default=true`, sending the header `anthropic-beta: efs-2026-10-01`.
2. For each workspace, read the `external_storage_id` fields under `inference_data_privacy`.
3. Keep every workspace where one of those fields equals the bucket's ID, for example `estrg_01SDCCSbTxrXDpWc1phhtcfK`.

The resulting list tells the group which departments the failure touches.